The owner of a cover-letter drafting service that runs on Claude reviews five automatically scored samples. She agrees with four and thinks the fifth deserved a lower mark. Her developer figures four out of five is close enough.

For an eval's grading method, it isn't. If the app's owner would have scored even one pilot case differently, the rubric (the criteria the grader applies) isn't ready. The review asks three things: would any case have been scored differently, is something she cares about going unmeasured, and is something being penalized that she doesn't actually mind?

The developer revises the rubric based on her answers and shows a fresh batch of graded letters. That cycle repeats until her judgment and the grader's line up, and it ends with her explicit yes on the final version.